# `client.beta.skills.create` and `client.beta.skills.retrieve` (Anthropic Python SDK)

`client.beta.skills.create(**params)` is the beta method in the Anthropic Python SDK that creates a skill. It sends POST /v1/skills, takes its inputs as keyword arguments, and returns a `BetaSkill`. Its companion, `client.beta.skills.retrieve(skill_id)`, fetches one skill by ID through GET /v1/skills/{skill_id}, and its result is a `BetaSkill` too. In the example, `client` is the SDK client and `params` is a dictionary of request parameters.

```python
created = client.beta.skills.create(**params)     # POST /v1/skills -> BetaSkill
fetched = client.beta.skills.retrieve(skill_id)   # GET /v1/skills/{skill_id} -> BetaSkill
```